# Self-test: Claude Code skills, aliases, and companion apps

Answer each item before reading the explanation.

**1. What does `/loop 5m check if the deploy finished` do?**
It uses the bundled skill `/loop [interval] [prompt]` to run that check repeatedly, with `5m` as the interval, while the Claude Code session stays open. A bundled skill is one that ships with Claude Code.

**2. What does `/proactive` do?**
It is an alias of `/loop`.

**3. What changes if you remove `5m`? What if you remove the prompt?**
Without an interval, Claude self-paces between iterations. Without a prompt, Claude runs the built-in maintenance prompt or your `loop.md`.

**4. Can a user in the terminal run this command?**

```
/motion an explainer of how our deploy pipeline works
```

No. The `/motion [brief]` skill makes a new animation as a Claude Motion artifact, but the terminal and IDE extensions do not offer it. It is available in local sessions in the Desktop app and in Anthropic-hosted cloud sessions. The user also needs Claude Code v2.1.323 or later and a Team or Enterprise account where the Motion template is available.

**5. Which command gets the Claude mobile app onto a phone?**
`/mobile` shows a QR code for the download. `/ios` and `/android` are its aliases.

**6. Why does a browser open after `/install-slack-app`?**
The command installs the Claude Slack app, and the browser is where the OAuth flow is completed.